**Subdomains in Claude for Government**

A subdomain counts as a separate domain in Claude for Government. Verifying `example.gov` therefore doesn't cover email addresses at `sub.example.gov`. This matters because Claude for Government routes users to a tenant by the domain of their email address. A tenant administrator whose members have addresses at a subdomain claims and verifies it as its own domain on the Identity and access page.